# Briefing: How `review-pr` Runs Its Agents and Ranks Their Findings

**Subject.** `/pr-review-toolkit:review-pr` is a command in the PR Review Toolkit plugin (anthropics/claude-plugins-official). Its frontmatter, the settings block at the top of the command file, describes it as "Comprehensive PR review using specialized agents".

**Inputs and tools.** The argument hint is `[review-aspects]`, and any aspects the user supplies are optional and arrive through `$ARGUMENTS`. The allowed tools are `Bash`, `Glob`, `Grep`, `Read` and `Task`.

**Launch modes.** Two approaches exist. In the sequential one, agents go one at a time and each report is complete before the next starts, which the command calls easier to understand and act on and good for interactive review. The parallel one is something the user can request, as shown below. All agents then launch simultaneously and their results come back together, which is faster for a comprehensive review.

```
/pr-review-toolkit:review-pr all parallel
```

**Agent behavior.** According to the command's notes, the agents work autonomously, each uses a model appropriate to its complexity, and their detailed reports carry specific file:line references that make the results actionable. Every one of them appears in the `/agents` list.

**Ranking.** After the agents finish, Claude is instructed to summarize the results in four groups. Critical Issues must be fixed before merge, Important Issues should be fixed, Suggestions are nice to have, and Positive Observations record what is good.